An observability engineer at a travel company built a dashboard from the events Claude Code sends to the company's own monitoring backend. Some plugins appeared under their real names, while others showed up with a generic label or no name, and he suspected a broken pipeline.

The pipeline was fine. When an organization exports Claude Code's OpenTelemetry events to its own backend, the marketplace tier decides which plugin names appear. A marketplace is the catalog a plugin is installed from, and the tiers are official, community and third-party. Official-tier names are reported as they are. For the community and third-party tiers, the plugin loaded event shows the literal string `third-party` and the plugin installed event omits the name fields, unless `OTEL_LOG_TOOL_DETAILS=1` is set. Checking each plugin's marketplace tier explains the pattern he saw.